The "Send" button in a furniture-store shopping assistant stays disabled while a reply is being typed out. Whenever a shopper's turn is interrupted, the button never comes back. The client, built on Claude Managed Agents, re-enables it only on the final message.

That final message is the buffered `agent.message`, and it might never arrive if the turn errors or is interrupted. With event deltas (beta, header `managed-agents-2026-04-01`), a live preview has no stop event of its own, so a client that waits solely for the buffered event can hang.

`span.model_request_end` still arrives in those cases. On receiving it, the client closes any preview that its buffered event has not reconciled, since no more deltas are coming for it. The shop's client then has two ways to end the typing state: the `agent.message` with the matching `id`, or `span.model_request_end`.